**`${user_config.KEY}` in Claude Code plugins**

`${user_config.KEY}` is the reference a Claude Code plugin writes to use a saved `userConfig` value, one that Claude Code prompted the user for, with `KEY` replaced by the option's key. Claude Code substitutes it in MCP server config, LSP server config, the `args` of exec-form hooks, and skill and agent content. An MCP server's `env` can use it like this:

```json
"env": { "BOT_TOKEN": "${user_config.bot_token}" }
```

Skill and agent content is restricted: only non-sensitive values are filled in there, and a sensitive value turns into a placeholder. Shell-form hook commands, monitor commands, and MCP `headersHelper` reject the reference.